Sending an API key and an authentication token side by side was possible in the Python v1, TypeScript v0 and C# v12 SDKs for the Claude API, since each had a separate header and a client configured with both transmitted both. That arrangement ends with the SDKs for API version `2026-10-21`. A client is limited to a single credential, because the key and the token now share `Authorization`.

```text
# Python v1, client with both
X-Api-Key: <key>
Authorization: Bearer <token>
```